**Q: My audit script sees `"enabled": null` on a channel and reports Claude as off. A colleague says that's wrong. Who's right?**

Your colleague is right. In the Claude Tag API, the beta for Claude Enterprise organizations that configures Claude in Slack, a channel's `settings` object contains only the values stored on that channel. Inherited values are not filled in.

A `null` in `enabled` means the channel inherits whether Claude is on. Channels inherit from their Slack workspace, and workspaces inherit from the organization's Slack defaults in claude.ai, so Claude could be on or off in that channel. The stored field alone can't tell you which. Have the script read what applies in the channel before it reports a status.